Faced with forty correct but sprawling solutions for a contest booklet, a volunteer editor wants one repeatable checklist instead of revising each by feel.

The Presentation Pass Prompt in Anthropic's math-olympiad plugin, found in `presentation_prompts.md`, supplies one. It is given to a fresh subagent along with a verified proof, and it has the subagent work through six questions in order. Hindsight shortcuts comes first and asks whether a much shorter argument now exists. Overkill asks whether any bound or construction is stronger than needed. What to cut looks for steps that verify without illuminating. Lemma granularity decides which lemmas are inlined and which stand alone. Order arranges the statement, the key idea and the details. Step names gives every step a number and a name. After these six, the subagent outputs clean LaTeX using the template that the same file provides.